**Cache hit rate across eval variants**

Cache hit rate, the share of tokens read from cache, has to be comparable across the variants in an eval of a Claude application. A variant runs warm when its requests find cached content and cold when they do not. If one runs warm and another cold, part of the measured cost and latency difference is an artifact of run order. Any comparison in which the cache-read share differs materially between variants should be flagged.